Hema Thanki, a member of Anthropic's product marketing team, keeps a private Slack channel with Claude through Claude Tag and makes her requests there in separate threads. Claude reads whatever she pastes or attaches, searches the Slack workspace and public documentation, and works in the background while updating a progress checklist. Its access is deliberately scoped: it works only from channels and documents it has been granted, and it tells her when it lacks access. Anthropic described this setup on August 28, 2026.